Whether Claude can reuse reasoning from earlier turns is checked on every request to certain models, in the Messages API and in Managed Agents alike. Two things settle whether a given deployment is affected: the model and the platform. Claude Sonnet 5.6 has the behavior on Microsoft Foundry (hosted on Azure), for instance, but isn't listed with it on Amazon Bedrock (as distinct from bedrock-runtime). The feature is called preserved thinking, and on the select models that support it, its status is always on.